# Review of a rollout plan: a GET-only connector in Claude Tag

**Proposed plan.** An admin with the **Owner** role wants Claude Tag to read from an internal API in two Slack channels, using `GET` and never `DELETE`. This is the service's first credential.

1. Add the connector on the **Claude's connectors** tab.
2. On the connector's page, select **Edit** from the **⋮** menu on the credential's row in **Access from**, and restrict the methods.
3. Limit the channels under **Assign access**.

**Review.** Step 2 is the right control for a saved credential. Where the credential has an allow rule, the **Edit connection** dialog restricts it by HTTP method and path, beyond its allowed websites. Step 1 is the problem. A service's first credential on that tab is on in every workspace and channel as soon as it's saved, so the unrestricted credential would be usable everywhere until steps 2 and 3 were done.

**Requested change.** Use a new bundle, a named set of access that applies nowhere until a row is turned on or a place is added.

1. In **Organization settings > Claude Tag**, select the **Bundles** tab under **Claude's access** and click **Add**. Enter a **Name**, pick a **Color** and **Icon**, and click **Create**. The **Description** is optional.
2. Under **What's in it**, click **Add** and choose **Connector**. The item saves immediately, but it applies only where the bundle applies.
3. Select **Edit** from the menu on the connector's row and set the method and path limits.
4. Add the places last. Under **Where it applies**, use **Add place** for each channel, then click **Save changes**.

Keeping this connector alone in its bundle is also a supported way to share one credential across several places.